**Auditing or blocking settings changes mid-session**

Enterprise security auditing of Claude Code settings changes, with the option of blocking them, is supported by a hook event that fires whenever configuration files change during a session. Anthropic introduced it in Claude Code 2.1.49. Blocking is optional, and the name of the event is `ConfigChange`.